**Q: We already force a settings refresh on our remote machines. Doesn't that also stop someone from running a Claude Desktop SSH session through Amazon Bedrock without our server-managed settings?**

That case takes a second key. `forceRemoteSettingsRefresh` refuses a session when Claude Code can't fetch your server-managed settings, but sessions that use another provider, such as Amazon Bedrock, don't fetch those settings. To refuse them, set `allowedProviders` in the remote machine's managed settings, meaning its Claude Code MDM policy if it has one, or else its managed settings file:

```json
{
  "allowedProviders": ["anthropic"]
}
```

The key also applies when someone runs Claude Code in a terminal on that machine. Even with both keys set, sessions can still start if they use credentials that don't fetch your settings.